In the Claude Cookbook, the notebook "latency optimization on the Claude API" follows an incremental method. Working with a sample agent and a latency eval built for it, the notebook applies a single latency reduction technique at a time. It also checks that output quality stays above a threshold, so the agent's answers are tested along with its speed. Latency here means the time the model needs to process a prompt and produce a response.